**Users who chose Always allow are asked again**

Sofia's spreadsheet viewer is an MCP App in Claude. To be helpful, she rewrites her tool's description each time a file opens, as in "Edit a cell in budget.csv." Users report being asked for permission again even though they picked **Always allow**.

The tool is an app tool, registered in the view (the rendered UI) for Claude to call. A saved approval choice applies to the tool as it was defined. Claude can ask again after a change to the tool's name, title, description, or input schema, or to the server tool that opens the view.

Sofia fixes the description as "Edit a cell in the file that is open in this view" and moves the changing value into the result:

```ts
return { content: [{ type: "text", text: "Edited B4 in " + fileName + "." }] };
```

App tools aren't available in every organization or conversation.